Once a Claude API request object has been built in Java, its values stay fixed. The Anthropic Java SDK gives request and response objects no setters, and edits to a builder never reach an instance that was already built. To get a second request with a 2048-token limit from one built with 1024, make a modified copy:

```java
MessageCreateParams params = MessageCreateParams.builder()
    .maxTokens(1024L)
    .addUserMessage("Hello, Claude")
    .model(Model.CLAUDE_OPUS_5_6)
    .build();

MessageCreateParams larger = params.toBuilder().maxTokens(2048L).build();
```

After this code runs, `params` still has a limit of 1024. The method that makes the copy possible is `toBuilder()`, which most classes provide alongside their builder; unions and enum-like classes lack both.